**Letting Claude run commands and edit code files**

Coding work through the Claude API can involve two needs: executing shell commands and changing files. For commands in a session that persists and keeps its state, use the bash tool. For opening and altering text files while debugging, fixing, or improving code, use the text editor tool. Neither is a server tool. Your application executes their calls and sends back each `tool_result`, using schemas that Anthropic publishes, which makes them Anthropic-schema client tools.